**Glossary: Terms Used in the Product Counsel Plugin**

These terms come from the Product Counsel Plugin (`product-legal`) in Anthropic's claude-for-legal repository.

**Practice profile.** This is the plugin's configuration. It is stored in the following file, which survives plugin updates:

```
~/.claude/plugins/config/claude-for-legal/product-legal/CLAUDE.md
```

The profile isn't static and improves with use. A user who wants to change it can edit the file directly, tell a skill to record a new position, or run setup again.

**Default.** A default is what a skill uses where the practice profile has not been tuned. The plugin's skills report when an output used a default that should be tuned.

**Claims taxonomy.** The marketing-claims-review skill uses this scheme, which has five types of claim: puffery, factual, comparative, implied and absolute. The review is started by passing the marketing copy to a command:

```
/product-legal:marketing-claims-review [copy]
```

**Matter workspace.** A matter workspace keeps one client or matter isolated so that its context does not leak into another. Workspaces are intended for multi-client private practice only. The command `/product-legal:matter-workspace` manages them, and its options are new, list, switch, close and none.

**Risk calibration table.** Built during setup from the company's past launch reviews, this table captures what the company actually blocks and what it waves through. Every other skill in the plugin reads from it.